`beta:worker` and `beta:environments:work` are two beta command groups of the Anthropic CLI (`ant`) that apply to self-hosted environments. Between them they drive and monitor the environment's work queue. The worker group has the actions `poll` and `run`; the other group has `stats` and `stop`. Appending `--help` shows the flags that each one takes.

```sh
ant beta:worker poll --help
ant beta:environments:work stats --help
```